**I use Claude Sonnet 5.6 daily on an individual plan. An image check stopped my response, I rewrote the message, and I got blocked a second time. Why does it keep happening?**

Your rewritten message may not be the problem. When Claude's automated image checks block you again after a retry, the cause may be an image from earlier in the conversation. Try opening a new chat and leaving that image out. These checks cover Claude Opus 5.6 and Claude Sonnet 5.6 on individual and Team plans, and they can make mistakes. You can also use "Send feedback" so that Anthropic can improve them.